**Version fields on a plugin object**

Three fields describe versioning in the Claude Enterprise Plugins API. `latest_version_id` identifies the newest version, and `served_version_id` identifies the one delivered to members. `served_version_pinned` defaults to `false`, and in that state the served version normally follows the newest. Versions cannot be altered once created. A new one results from every upload, regardless of whether it arrived through the Plugins API, through claude.ai or through a Git synchronization.